**Q: Can I control who gets the Claude browser extension? Enterprise plan.**

Yes, through the Claude in Chrome capability in custom roles. Claude in Chrome is the browser extension that lets Claude browse and act on web pages on the user's behalf, and this capability grants or restricts access to it.

Go to Organization settings > Roles, edit a role, and toggle Claude in Chrome on for the groups that should have it. The feature must be enabled at the organization level first, because no custom role can grant something disabled there. The toggle only governs members whose role is set to "Custom," and a member has access if any of their custom roles grants it.